# Where each MCP tunnel CA replacement ends

The last step of a certificate authority (CA) replacement on a Claude Enterprise MCP tunnel depends on what you supplied at deployment. Two cases on Helm show the difference, assuming an install named `mcp-tunnel`.

| | You supplied a server certificate | You supplied a CA and its key |
| --- | --- | --- |
| Helm value | `serverCertSecret` | `caSecret` |
| Gate before revoking | Tool-call test | Tool-call test |
| Final step | Owner revokes the old CA | You delete the old CA's Secret |

**With a supplied server certificate,** the closing sequence has three parts in a fixed order. Every install serves the new certificate first. The tool-call test runs next, and it stands between the new certificate going live and the old CA going away. A pass lets you ask an Owner (or Primary Owner) to revoke the CA with the old fingerprint under **Certificates**, and the procedure ends there.

**With a supplied CA and key,** the Owner's revocation is followed by cleanup in each cluster. Remove the old CA's Secret, using the name you recorded from `certificates.caSecret` before you changed it. A repeated step may also have left a new CA Secret that nothing uses, and that one is removed too. Two Secrets must survive: `mcp-tunnel`, and whichever Secret `certificates.caSecret` names now. This deletion step is for Helm only.

In both cases, revoking too early makes requests fail immediately on installs that still use the old CA. When the old CA was revoked before the replacement started, leave out the revocation step.